An organization's plugins and skills for Claude Desktop remain in its own repositories or on devices rather than with Anthropic. Content does leave those places when Claude reads it, because anything Claude reads joins the conversation sent to the inference provider. The only plugin-related data that the Enterprise Admin Console saves is where the marketplaces are located and the installation settings.